**Different teams, different starting models**

A coding team and a team that handles routine drafting don't necessarily need the same model. The first may benefit from beginning with the most capable one, while the second may do its work without that level of capability. Claude Enterprise accommodates both: each group's custom role can carry its own default model, and a model restriction can remove a costly option from the picker of a group that would gain little from it. Choosing settings on this basis is called task fit, the main reason besides spend for adjusting them.